**Q: I'm new to the Allium plugin for Claude and noticed one entry that starts with a slash. Am I right that it takes a blockchain question and answers it using SQL?**

A: That's correct. The entry is the `/allium-query` command, and the plugin's marketplace listing describes it in one line: "Answer a blockchain data question with SQL against Allium."

```
/allium-query
```

What goes in is a question about blockchain data, and the answer comes from SQL run against Allium. It is the only slash command in the Allium listing. The plugin separately includes an agent named `sql-expert`, which writes, debugs or optimizes SQL against Allium's blockchain data.